**Briefing: Email Marketing for GoHighLevel**

Email Marketing for GoHighLevel is a plugin from MakeBox, listed in the Claude marketplace on claude.com. Its core job follows a campaign email from draft to results. A user writes a newsletter or campaign email and sees it as it looks in the inbox. The email is saved as a draft in GoHighLevel and is scheduled after the user says yes. The user can then see how many people opened, clicked, unsubscribed or were not reached.

**What it contains.** The plugin includes one connector and seven skills. The connector is named Makebox Ghl and connects to `mcp.makebox.ai`. Each skill is a named task with a description of what it does and when to use it. The seven are:

- `check-email-results`
- `compare-email-campaigns`
- `improve-email-subject`
- `manage-email-templates`
- `more-gohighlevel-tools`
- `schedule-email-campaign`
- `write-email-campaign`

Six of the names refer to email work, and `more-gohighlevel-tools` is the one that points beyond it.

**How far it reaches.** The plugin's name mentions only email, but its marketplace listing says that users get all MakeBox tools for GoHighLevel, "not only email campaigns." The listing counts more than 700 actions, for contacts, conversations, calendars, deals, workflows, invoices, social posts, AI agents and more.